**Q: I'm new to all this and keep hearing that agents are complicated. What is the main idea that the `agents` example in anthropics/claude-quickstarts is trying to teach?**

The central idea is that an agent can rest on a simple foundation, which the project's README states as "LLMs using tools in a loop." According to the README, the `agents` project in anthropics/claude-quickstarts shows how sophisticated AI behaviors can emerge from that foundation. The project demonstrates how to build effective agents with the Claude API, and it links to Anthropic's engineering article on building effective agents at https://www.anthropic.com/engineering/building-effective-agents. In other words, the code takes a large language model, gives it tools, and lets it use them repeatedly.